Late on a Friday, a small nonprofit's only sysadmin needs to take one service account out of one workspace and would rather type a single terminal command than write a program.

The Claude API's beta organization API covers this with Remove Workspace From Service Account, which curl can call directly:

```bash
curl https://api.anthropic.com/v1/organizations/service_accounts/$SERVICE_ACCOUNT_ID/workspaces/$WORKSPACE_ID \
    -X DELETE \
    -H 'anthropic-version: 2026-10-21' \
    -H "Authorization: Bearer $ANTHROPIC_API_KEY"
```

He sets `SERVICE_ACCOUNT_ID` and `WORKSPACE_ID` to the two IDs. Despite its name, `ANTHROPIC_API_KEY` must hold an OAuth access token with the `org:admin` scope, from `ant auth login --scope org:admin` or a workload identity federation rule; Admin API keys are not accepted. Success returns 200. An archived workspace returns 400, and a request against the implicit default-workspace membership returns 200 while leaving that membership in place.